**Q: If I run my Claude Managed Agents sandbox on my own servers, which operational jobs land on me?**

With a self-hosted sandbox in Claude Managed Agents (beta), you become the operator of the worker hosts. The worker is the program you run that carries out the agent's bash and file tool calls and sends each result back, and the worker hosts are the machines it runs on. Four duties come with that role:

- Harden the sandbox image.
- Control network egress, meaning the outbound traffic from those hosts.
- Store and rotate the environment key, which the worker authenticates with.
- Isolate sessions from each other.

A cloud environment, where Anthropic runs a fresh container for each session, leaves you with nothing to operate. Self-hosting is the option for tools that must run on infrastructure you control.